**Q: Before a citation from a research-start roadmap goes into something for a client, what does a student have to do?**

Verify it on a research platform. The roadmap from the research-start skill, in the legal-clinic plugin of Anthropic's claude-for-legal repository, carries a notice headed "Cite verification — required before use." It states that the citations were generated by an AI model and have not been verified. Before relying on any case, statute or rule, or including it in client work, the student must run it through Westlaw, CourtListener or the clinic's research platform to check accuracy and current good-law status. The notice also tells the student to flag unverified citations to the supervisor.